A software company's vice president of engineering is weighing an AI assistant and wants to hear from a peer at another software firm about how it fits into daily work.

Taylor McCaslin, Product Lead for AI and ML Tech at GitLab, gave such an account in Anthropic's Claude Enterprise announcement of September 10, 2024. GitLab was named there as an early customer. McCaslin said: "Claude offers our team members a tool that feels like an extension of their work and expertise, allowing us to take on more complex tasks and deliver greater impact while ensuring GitLab's IP remains private and protected." The statement makes two points from GitLab's side: the team could take on more complex tasks with greater impact, and its intellectual property stayed private and protected.